**How defensive does my driver's state-reporting method have to be?**

Very, because it runs often and its failures end the run. The browser toolset in the Python and TypeScript SDKs (beta) calls `_browser_state` (`browserState` in TypeScript) after each call that returns a result, and that includes calls that were refused or that failed. The report must list every open tab, and whenever at least one tab is open, exactly one has to be active.

An exception here isn't passed to Claude. Whatever the method raises, even the `ToolError` that members normally use for recoverable errors, makes the SDK raise `ToolsetUsageError`. Claude reads nothing and the run stops.